Sofia's team defined five of their own subagents in Claude Code, each with a distinct name. On her dashboard all five collapse into a single bar labeled "custom", while the agents that come with Claude Code show up individually.

This is how the `agent_type` attribute of the OpenTelemetry event `claude_code.subagent_completed` works. Built-in agent names appear verbatim, and so do the names of agents from official-marketplace plugins. Every other agent name is replaced with `"custom"` unless `OTEL_LOG_TOOL_DETAILS=1` is set. To see her team's names, Sofia adds that variable to the environment where Claude Code already exports telemetry:

```bash
export OTEL_LOG_TOOL_DETAILS=1
claude
```

The variable is not specific to `agent_type`. On the same event it also makes `plugin.name` show the names of plugins outside the official marketplace, which otherwise appear as `"third-party"`.